Before approving a project, the finance officer of a language school asks the developer a blunt question: which of the video features on the wish list will force them onto a paid plan? The list includes saving classes for later, letting students join by telephone, live translations, chat and screen sharing.

For the Zoom Video SDK UI Toolkit, Zoom's set of pre-built video chat components, the Zoom plugin's reference in Anthropic's knowledge-work-plugins repository marks exactly three components as needing a paid plan:

- `recording`, which is cloud recording
- `phone`, which is joining by phone audio
- `caption`, which is live translations

Every other component it lists is marked as not needing one. For the school, the first three wishes depend on a paid plan, while `chat` and `share` (screen sharing) do not. All of these names are keys that the developer toggles in the config's `featuresOptions` object.